Self-employment tax, the federal bracket table, 1099-NEC and W-9 are all matters of US federal tax, which is the only tax system that the two paths of Anthropic's tax-season-organizer skill (Small Business plugin) cover. Claude is therefore instructed to establish where the business is before it chooses between those paths: it reads `Country` in the `## Business context` block and asks if nothing is there. The skill labels this check Step 0.